**What comes back after an RBAC Group is created**

After a Claude Enterprise organization creates a group through the Claude API, the response reports the group's ID (`id`), its name (`name`), its attached role IDs (`role_ids`), how it was created (`source_type`), when it was created (`created_at`) and when it was last updated (`updated_at`). A further field, `type`, holds the constant `"rbac_group"`. Together these make up the `RBACGroup` object, the return value of Create RBAC Group (`POST /v1/organizations/rbac_groups`). The RBAC Groups API is limited to Claude Enterprise organizations.